`--verbose`, `--model`, and a wrapper-injected `--session-id` or `--plugin-dir` are examples of global `claude` flags that Claude Code treats as harmless to drop when they come before the `remote-control` verb. It ignores them, and Remote Control starts. For example, `claude --verbose remote-control` starts the server with `--verbose` ignored. A global flag that Claude Code doesn't yet recognize as harmless makes it refuse to start. A flag added in a newer release can therefore trigger the refusal until a later release marks it harmless.